**I was going to drop an Anthropic API key into our CI secrets for `ant apply`. Is that the usual setup, and does it matter which workspace it belongs to?**

For CI, use Workload Identity Federation instead of a stored API key. With federation, the job exchanges an identity token (in GitHub Actions, the OIDC token) for access.

The organization and workspace matter a great deal. `ant apply`, the `ant` CLI command that manages Claude API resources from files, writes both into its lockfile, `claude-lock.json`. The identity your job authenticates as has to reach that organization and that workspace. If the credentials resolve to any other organization or workspace, `ant apply` refuses them.